After finding ready-made example code for running the agent's tools inside a sandbox, a developer on a fitness-coaching app pasted it into his per-session container unchanged. The code looks for a key that his launcher deliberately leaves out.

His launcher is right, and the example is what needs changing. Anthropic's samples for running the SDK worker inside the sandbox read the environment key, `ANTHROPIC_ENVIRONMENT_KEY`. They therefore don't work as they are for production workers on a self-hosted Claude Managed Agents server.

On that server, the environment key is accepted for every session in the environment, so it stays out of a session's container. The container gets the work item's secret, which is valid for that one session only, in a file named by `ANTHROPIC_WORK_SECRET_FILE`. He should adapt the sample to that setup instead of adding the key back, and build the worker on the latest SDK version.